An operations manager at a small consultancy keeps a spreadsheet of the add-ons his colleagues use with Claude, with a row for each one and a column for the tools it brings. An analyst has just asked to add the one that charts polling on President Trump, and the manager needs the exact entry for that column.

The add-on is The Economist - Graphs, a plugin in the Claude marketplace on claude.com. Under the heading "Tools", its page lists exactly one:

```
economist_trump_approval_tracker
```

He copies that identifier into the spreadsheet as written, in lower case with underscores. For the description column, he can use the listing's own account of the plugin: it retrieves and visualises data from The Economist's Trump tracker, returns the latest figures, and analyses trends where time-series data are available.